Chatbase, a customer support platform that uses Claude, serves both business-to-business (B2B) and business-to-consumer (B2C) companies, according to Anthropic's case study. Its customers range from startups to enterprises like PWC, and it provides support across multiple languages and regions. The case study placed 60-70% of Chatbase customers in the US and Canada and noted a growing presence in Brazil.